To build students' metacognitive awareness, their awareness of how they think, an educator teaching AI Fluency can assign a learning journal or a personal policy statement. Such work should be varied so that fatigue does not set in. The Teaching AI Fluency course on Claude Academy groups these tasks under the name reflection-based assignments.